**When one organization blocks a parent's project report**

One organization without access to project tags is enough to make a report fail with `400` if the request reads that organization, uses a parent organization's key, and groups or filters by project. The way around it in the Usage and Cost Analytics API is to name only the other organizations. The parameter for this is `organization_ids`, written `organization_ids[]` in curl, `organizationIds` in Java, `organizationIDs` in PHP, `OrganizationIds` in C#, and `OrganizationIDs` in Go. Project reporting is in beta, and other parent organization rules continue to hold.